A hard product ceiling, in an eval of a Claude app, is a firm limit that the product places on one of the side-channel metrics, the per-case measurements such as latency, cost or output length that sit beside output quality. "Must answer in under 10 s" is an example of a ceiling on latency. Only some metrics carry one, and which metrics matter at all is decided by the product flow being evaluated.